A custom subagent in Claude Code is a specialist agent that is defined once and reused. After it is in place, Claude delegates to it automatically whenever a task matches its description, with no prompting required. It can also be invoked by name, as in Anthropic's example request: "Have the security-reviewer look at the staged changes."